**Restricting where Claude works and reads in a Code session**

Two separate questions decide the folder limits of a Code session (the embedded Claude Code interface) in Claude Desktop on third-party (3P). For which folders Claude works in, the administrator lists them in `allowedWorkspaceFolders`. For limiting what Claude reads, the key is `blockReadsOutsideWorkingDirectories`. Each goes wherever the devices get their configuration. Whether shell commands are bound depends on the sandbox, which doesn't cover them on Windows devices or on certain other machines and configurations, and a session with Claude Code's own managed settings ignores Claude Desktop's sandbox policy by default.